Margins and growth rates are not worked out at the moment a company's quarterly financials are fetched for an S&P Global earnings preview. Claude is told to write down raw data only at that stage and to leave the calculations for the next one, Phase 6. The rule applies to Phase 5 (Financial Data Collection) of the `earnings-preview-single` skill, which is part of the partner-built S&P Global plugin in the anthropics/financial-services GitHub repository.